A platform administrator inherited a container image for a service that uses the Python Claude Agent SDK. The build has an extra step that installs Claude Code separately, and he wants to know whether it can go.

It can, provided that the SDK is version 0.1.8 or later. Version 0.1.8 of the Python SDK began including Claude Code in the package by default, which removed the requirement to install it separately. Installing the Python package is enough:

```bash
pip install "claude-agent-sdk>=0.1.8"
```

A separately installed build remained possible. If another team at his company prefers its own installation of Claude Code, it sets the `cli_path` field in the SDK's options to use that build instead of the included one.